**Q: Is turning on CMEK for Claude Enterprise invisible to members, or should I schedule a team review first?**

Schedule the review, and hold it before setup. Customer-managed encryption keys (CMEK) turn some Claude Enterprise features off and change others. For example, members can't start new Claude Code sessions on the web, and artifacts can't be shared publicly. Go through Anthropic's list of these features with your team.

Two cautions apply. The list is not exhaustive, so a feature that's missing from it might still be affected. Beta and research preview features also carry extra risk: they might not be covered by your key, and they can break in CMEK organizations.